Doors open at seven for a conference Q&A app, and hundreds of attendees ask Claude about the same long program within minutes. The developer's plan is a script that fires a dummy question beforehand, hoping that the program will be ready for reuse when the crowd arrives.

Prompt caching, the Claude API feature controlled with `cache_control`, has a documented answer for this: pre-warming. The page `https://platform.claude.com/docs/en/build-with-claude/prompt-caching.md` describes it, including what pre-warming rejects, which the developer should check before replacing the script.

Other topics on that page map to the conference's remaining questions:

- Cache durations bear on how early to pre-warm.
- Concurrent-request timing matters for the rush at seven.
- What invalidates the cache matters when organizers edit the program mid-event.
- Pricing benefits support the cost estimate.

Implementation examples are included there too.